Kofi built an internal dashboard listing the buckets his organization has connected to Claude. It throws a missing-key error on some rows, always when reading the bucket's friendly name or the profile it belongs to.

His data comes from the `org_external_storage_created` activity in the Claude API's Compliance API feed (`GET /v1/compliance/activities`), which records a bucket the organization owns being registered as External Storage. Both fields that break his code are optional. `display_name` is absent when no name was set. `user_profile_id`, the tagged ID of the user profile the External Storage is bound to, is absent when it is not bound to one. Both are typed as optional string or null. In Python, with `activity` as one parsed JSON item, he handles both cases:

```python
label = activity.get("display_name") or activity["external_storage_id"]
profile = activity.get("user_profile_id")
```